**Hobby project here, maybe 40 hours of sandbox time a month through Claude's code execution tool, no web tools. Will I owe anything for that time?**

Not for the execution time, provided your organization's total stays inside the allowance. Each organization receives 1,550 free hours of code execution usage per month, and 40 hours is far below that. Only usage beyond 1,550 hours is charged, at $0.05 USD per hour, per container. Token costs still apply as usual.

This allowance matters for requests like yours, which include neither `web_search_20260209` nor `web_fetch_20260209` (or later versions); requests with one of those tools carry no code execution charge. When estimating hours, remember that execution time has a 5-minute minimum and is billed whenever files are included, even if the tool is never called.